Is there any pairing of model and platform where an agent's workflow runs are past the beta stage? There isn't. An agent on `claude-opus-4-8` and an agent on `claude-sonnet-5` both use a beta feature when they write a program to run many agents and start it, whether on the Claude API, Claude Platform on AWS, or Claude Models on Google Cloud (Anthropic managed). That Claude Managed Agents feature is dynamic workflows, and it is in beta on every model.